The right audience for a struggling product is often already present in its data, just underweighted. Alternatively the audience may be correct while the value proposition fails to resonate, in which case changes to onboarding, messaging or core feature emphasis may help. Sometimes the disconnect runs deep enough to demand a more fundamental change. Claude can help a founder examine these possibilities, says Anthropic's "The Founder's Playbook: Building an AI-Native Startup," which regards evidence against the starting direction as the minimum viable product stage doing its job rather than as a failure.